A firm principal pulls a memo explaining a rebalance months after it was drafted, having never seen the chat that produced it. A sentence starting "I found" would leave the speaker unclear. The portfolio-rebalance-review skill in Anthropic's Claude for Financial Advisors plugin requires the review file to be written in the advisor's voice or in none. Claude never appears in it as "I", "me" or "my". The rule applies to the drift analysis and to the rebalance rationale memo, which is a books-and-records item that other people read without the conversation around it. The chat close is different: it is a message rather than part of the file, so the rule doesn't cover it.